**Self-hosted Claude Managed Agents: access and platforms**

Self-hosted Claude Managed Agents is the form of Claude Managed Agents that you deploy and operate yourself. A deployment runs on one of two platforms, Kubernetes or Docker Compose. To request access, contact your Anthropic account team. If you belong to a Claude Console organization that already has access, sign in to the Claude Console at https://platform.claude.com and switch to that organization.